The `type` field of `purview_sensitivity_labels` in Anthropic's Compliance API says whether Anthropic read a file's Microsoft Purview sensitivity labels (beta, Claude Enterprise). Besides `found`, it has three defined values:

- `unreadable`: Anthropic couldn't read a label, for example from a damaged, password-protected, or older-format Office file.
- `not_applicable`: Anthropic doesn't read labels from this kind of file, such as an image.
- `not_checked`: Anthropic didn't read the labels, as with files over 30 MiB, or the read didn't finish.

Treat any other `type` value as `not_checked`.